A `retries_exhausted` idle in Claude Managed Agents (beta), which reports an agent turn that failed on an error, can be temporary. When a workflow run (an execution of the agent's multi-agent program) has ended and the agent has yet to read its result, the server begins a new turn without anything from you. The session returns to `running`, and the next idle is the one to wait for. A client loop written to exit on `retries_exhausted` quits even when that new turn is about to begin.